A systems programmer who has edited text with modal keys for twenty years updates Claude Code, the terminal coding tool, and types the slash command he always used to switch on those keybindings. The command is gone.

The explanation is in the changelog for Claude Code 2.1.92, which removed the `/vim` command. Vim mode itself remains available, and the toggle is found in the configuration menu. To switch it on or off, he runs `/config` and goes to Editor mode:

```
/config
```

That release dropped a second slash command as well, `/tag`. If his personal cheat sheet lists `/vim` or `/tag`, both entries are out of date from 2.1.92 onward, and the vim entry should read `/config` → Editor mode.